# Memo: overtime exposure when terminating exempt staff

**Subject:** how the termination-review skill in the employment-legal plugin (anthropics/claude-for-legal) treats possible exempt misclassification

**The exposure.** An exempt employee is salaried and receives no overtime. According to the skill, terminating someone who was wrongly classified that way leaves the person with a ready-made claim under the FLSA (Fair Labor Standards Act) and state wage law, carrying liquidated damages and attorneys' fees. In California the skill adds PAGA exposure. It cautions that a separation agreement may not be able to release these claims cleanly, and it describes a terminated plaintiff with unpaid-overtime exposure as the most litigated wage-and-hour fact pattern in the high-threshold states.

**Who gets flagged.** The flag needs state, classification and title together, and any two alone do not trigger it. The state must have a high exempt salary threshold: California, New York, Washington, Colorado, Alaska, or another state listed as high-threshold under `## Wage & hour` in the plugin's configuration. The employee must be classified exempt. The title must include "supervisor," "lead," "coordinator," "analyst," "administrator" or "specialist," matched case-insensitively, or be an equivalent-scope title that the practice profile marks as risky.

**How the amount is built.** Back pay is not calculated inside termination-review; it goes to Step 2a of `wage-hour-qa`. As termination-review describes that step's regular-rate scaffold, non-discretionary bonuses, commissions and shift differentials count toward the regular rate as §207(e) inclusions. Overtime hours already paid at straight time draw a 0.5× premium, while other overtime hours draw 1.5×. Section 216(b) supplies liquidated damages, and §255(a) sets the limitations period at 2 years, or 3 years if willful. Each resulting number is tagged `[verify — consult wage-and-hour counsel before asserting or paying]`.